**Briefing: the marketplace listing for Explanatory Output Style**

*What it is.* The Claude marketplace lists Explanatory Output Style with this description: "Adds educational insights about implementation choices and codebase patterns (mimics the deprecated Explanatory output style)". The plugin places those insights in Claude's responses.

*Where it comes from.* An output style called "Explanatory" has been deprecated. The plugin carries the same name and recreates that style's functionality, so the educational commentary is available in plugin form.

*How it is classified.* The listing appears in the Engineering category and in the Code category. Its developer tier is Verified, a label the marketplace applies to plugins from developers whose identity has been verified by Anthropic. The label is a statement about the developer's identity.

*What the output looks like.* The teaching content is set apart in a distinctive insight box. The listing gives this example of the format:

```
★ Insight ─────────────────────────────────────
[2-3 key educational points about the code]
─────────────────────────────────────────────────
```

The box has three parts. At the top is the "★ Insight" header, followed on the same line by a horizontal rule. In the middle are the key educational points about the code, two or three in number, shown here by a bracketed placeholder. At the bottom is another horizontal rule, which marks the end of the insight.